**Three outcomes at a token-counting ingestion gate (Claude API)**

The token-counting endpoint of the Claude API can act as a gate for user-supplied input that has no size limit. The application counts each payload at ingestion, before a model call is made. A payload that turns out to be oversize gets one of three treatments: it is truncated, it is summarized, or it is routed to the Files API. The order is the point: count first, then choose. The endpoint rejects server tools, so it cannot size a request that includes them.